Removing just one number from a Zoom Phone shared line group requires the number's ID in the path: `DELETE /phone/shared_line_groups/{slgId}/phone_numbers/{phoneNumberId}` (`deleteAPhoneNumberSLG`). If that last segment is left off, the request becomes `DELETE /phone/shared_line_groups/{slgId}/phone_numbers`, which unassigns every phone number of the group (`deletePhoneNumbersSLG`). Numbers get onto the group through a POST to that shorter path, listed as `assignPhoneNumbersSLG` in the endpoint inventory of the partner-built Zoom plugin in anthropics/knowledge-work-plugins.